**Q: Colleagues in our sister Claude Enterprise organization are the same company, so they count as internal when I invite them to an artifact, right? And if I revoke access, it's gone for them?**

Neither assumption holds. A colleague invited from another organization under the same parent organization (a beta feature on Enterprise plans) is treated as an invitee from outside your organization, so they count toward the limit of 50 people per artifact.

Revoking access also has a gap. Whether they're a Viewer, Commenter, or Editor, they can duplicate most artifacts into their own organization. Removing them ends their access to your artifact but leaves any such copy in place.